**Documenting why a matter is heightened or clean-team (product-legal plugin)**

When a client engagement, called a matter in Anthropic's claude-for-legal product-legal plugin, is marked heightened or clean-team rather than standard, its file captures three points. One is the reason for that level. Another is who may see the matter files. The third is whether cross-matter context (reading across matter folders) is permissible for this matter even if the setting is globally on. The matter-workspace skill's `matter.md` template keeps these under `## Notes on confidentiality`.